**Sometimes I want one exact function called, and other times I only care that some tool runs. Does the Claude API treat those differently?**

It does. Both cases are forced tool use, which makes Claude call a tool even when it could answer directly, and both are set through the `tool_choice` parameter in the Messages API. Type `tool` forces the one tool that you name. Type `any` requires a call but leaves the pick to Claude.

```python
tool_choice={"type": "tool", "name": "get_weather"}  # your pick
tool_choice={"type": "any"}                          # Claude's pick
```

Check your model first. Either type returns a 400 error on Claude Fable 5.2 and 5.1, Claude Mythos 5.2 and 5.1, Claude Opus 5.6 and 5.5, and Claude Sonnet 5.6 and 5.5.